**Progressive disclosure, second level, in Agent Skills**

Progressive disclosure is the staged way Claude loads Agent Skills, which are packages of specialized expertise. At the first level, Claude has only each Skill's metadata, its name and description. The second level happens once a Messages API request supplies a task: Claude automatically matches the task to the relevant Skill and loads that Skill's full instructions. For example, in a `claude-opus-5-6` request that includes the `pptx` Skill and the code execution tool, asking for a presentation leads Claude to read the PowerPoint Skill's instructions and then run its code to create the deck.